**Claude SMB Tour this fall: which cities, and what does it cost?**

The workshops are free and last half a day. Alongside its fall release of Claude for Small Business, Anthropic announced that the Claude SMB Tour, its in-person workshop series for small business owners, was returning with its partner Tenex. The ten US cities on the fall schedule were Boston, Pittsburgh, Detroit, Minneapolis, Phoenix, Memphis, Savannah, Bentonville, Tampa, and Raleigh. This was the tour's next leg. On the spring leg, Anthropic said, more than 1,000 owners in 10 cities told it what they wanted Claude to take on next.